To get a summary of the messages it has sent, at a time of its own choosing, an application can ask the Claude API to produce one. The summary comes back as a signed compaction block. The application requests it by sending the top-level `compaction` parameter, the mechanism behind on-demand compaction, which has been in beta on select models since Anthropic's announcement of September 14, 2026.